A ski resort's snow-report bot, built on the Claude API, is being pointed at a different Claude model. One request parameter errors on that target model, and removing it was among six edits made while tuning. The developer worries that a cautious teammate will revert it along with the stylistic tweaks.

The final report of `/claude-api hillclimb`, the loop that improves an app against a fixed eval, handles this with a tag. Each change currently applied to the codebase is listed, and one that fixes something broken is marked `[REQUIRED]`. A parameter that errors on the target model is the typical example.

The entry could read: "`[REQUIRED]` Removed the request parameter that errors on the target model, so calls complete." Edits that are judgment calls get `[TUNE]` instead, which shows the teammate that this fix belongs to a different category.